**Incident note: worker failed at startup after an SDK upgrade**

*What happened.* Our Python worker for a self-hosted Claude Managed Agents environment (tools execute in our container, the agent loop stays with Anthropic) raised an error as soon as it built its `AgentToolContext`, the object that sets the working directory and path limits for the agent's tools.

*Cause.* We still passed `unrestricted_paths`. The SDK no longer accepts that option, and passing it raises.

*Why we missed it.* A teammate saw `--unrestricted-paths` in `ant beta:worker poll --help` and assumed the SDK matched. That flag belongs to the `ant` CLI worker, alongside `--max-idle` (default `60s`), `--log-format`, `--environment-key` (overrides the env var) and `--workdir` (default `.`, the directory that tool calls are sandboxed to). CLI flags fall back to `ANTHROPIC_ENVIRONMENT_ID` and `ANTHROPIC_ENVIRONMENT_KEY`. None of this restores the SDK option.

*Fix.* We removed the option and named the extra directories in `allowed_roots`. The rules now in effect:

- `read`, `write`, `edit`, `glob` and `grep` reach the working directory and anything in `allowed_roots` (`allowedRoots` in TypeScript, `AllowedRoots` in Go).
- `write` and `edit` reject paths under `read_only_roots` (`readOnlyRoots`, `ReadOnlyRoots`).
- Memory store directories need no manual entry when `EnvironmentWorker`, the SDK's poll-and-execute loop, runs the session. It adds them to these lists itself.

*Open risk.* Both lists are a guardrail for the five file tools. They do nothing to `bash`, so a shell command is not held to these roots.